**Raw numbers please: pass rate and price per attempt for each Claude Opus 5.5 coding setup Anthropic reported.**

From Anthropic's internal benchmark of 134 repository coding tasks on Claude Managed Agents (October 21 to 23, 2026):

| Configuration | Passed | Cost per attempt |
| --- | --- | --- |
| Claude Opus 5.5 alone, `medium` effort (its default) | 72.1% | $4.78 USD |
| With Claude Haiku 5.5 subagents at `medium`, no added prompt | 68.8% | $3.35 USD |
| Same subagents, 113-word delegation prompt | 67.9% | $3.27 USD |
| Claude Opus 5.5 alone, `low` effort | 63.0% | $1.84 USD |

The orchestrator ran at `medium` in both subagent rows, and the delegation prompt was its system prompt. Costs are list-price token costs with 5-minute prompt caching, excluding session runtime.